**Worked example: starting in Manual mode and changing modes mid-session**

A developer wants every Claude Code terminal session on her machine to begin in Manual mode, where Claude asks before most edits and shell commands. She saves this in `~/.claude/settings.json`, using Manual mode's config value, `default`:

```json
{
  "permissions": {
    "defaultMode": "default"
  }
}
```

She starts a session, and the status bar shows a gray `⏸ manual mode on`.

**Step 1: edits.** One press of `Shift+Tab` moves the session to `acceptEdits`, and the bar reads `⏵⏵ accept edits on`. A second press would bring `⏸ plan mode on`, unless `/plan` opens a sidebar in her session, in which case `plan` is passed over. She stays in `acceptEdits`.

**Step 2: a Bash prompt.** Claude asks to run a Bash command. Her Claude Code version is v2.1.247 or later and auto mode is available, so the prompt offers **Yes, and switch to auto mode**. The option appears in both Manual and `acceptEdits` modes. Selecting it approves the command and hands later review to auto mode's classifier model. The bar changes to `⏵⏵ auto mode on`.

The option would have been missing in three cases: a PowerShell tool prompt, a prompt forced by one of her `ask` rules, or a prompt forced by a hook. Auto mode still shows the prompts forced by `ask` rules and hooks, so switching would not remove them.

**Step 3: back to Manual.** From `auto`, a single `Shift+Tab` returns the session to `default`, and `⏸ manual mode on` reappears.